**How to limit Claude to at most one tool call in the Messages API**

Some applications are written to handle a single tool call at a time. An order-handling loop, for example, might run one action, record its result and then ask Claude what to do next. Parallel tool use, in which Claude uses more than one tool at once, does not fit that design. The Claude API has offered a switch to turn it off since October 3, 2024.

1. Find the `tool_choice` field in your Messages API request.
2. Inside that field, set the flag below. It belongs within `tool_choice`, not at the top level of the request.

```
disable_parallel_tool_use: true
```

3. Write your handler to accept zero tool calls as well as one. The setting ensures that Claude uses *at most* one tool, which is a ceiling and not a requirement to call a tool.

Two other dated changes are useful background when you maintain tool-calling code. On January 15, 2025, the Claude API added the ability to prefill Claude's response when using tools. Prefilling means supplying the opening of the response yourself.

The other change concerns conversation history. Since October 8, 2024, the Messages API merges consecutive `user` messages, or consecutive `assistant` messages, into a single message where it previously returned an error. The same update dropped the rule that the first input message must have the `user` role. A loop that appends two messages with the same role in a row is therefore not rejected for that ordering.